**Odd one: a Claude API request was declined while our Priority Tier capacity still had room. How is that possible?**

Check your regular rate limits. A request assigned to Priority Tier draws from two pools at once: your committed Priority Tier capacity and your organization's regular rate limits. Priority capacity is not a separate allowance that sits outside those limits. If serving the request would exceed the rate limits, the API declines it, however much Priority Tier capacity remains. When sizing traffic, track both. Priority Tier, which puts requests ahead of all others, is available only to organizations with an existing capacity commitment, as service tiers are legacy and commitments are no longer sold.